Add a Telemetry Destination Workspace is the Claude API organization endpoint that puts one workspace onto a telemetry destination's workspace list. It is a `POST` request with two identifiers in its path: `{destination_id}` for the destination whose list changes and `{workspace_id}` for the workspace being added.

```
POST /v1/organizations/telemetry_destinations/{destination_id}/workspaces/{workspace_id}
```

Each call adds a single workspace, the one named at the end of the path.